**A single answer from Claude Code with no interactive session**

Sometimes a developer wants one response, such as an explanation of a function, and has no need for an ongoing conversation in Claude Code's interactive mode. For that case there is a way to send a one-off query from the terminal and have the program exit afterward:

```bash
claude -p "explain this function"
```

The flag that produces this run-and-exit behavior is `-p`, written in general as `claude -p "query"`.